An operations engineer at a music streaming startup opens her AWS logs in her usual region and finds no trace of Anthropic, although the playlist-tagging tool's bucket has been in use for a month.

She is looking in the wrong region. With customer-owned storage on Amazon S3 under Enterprise Frontier Safeguards (beta), AWS CloudTrail records a call in her account each time Anthropic assumes one of her IAM roles. Those records are in CloudTrail **Event history** in `us-east-2`. Event history displays one region at a time and keeps them for 90 days with no setup.

Each record has a source identity naming the kind of work, and every later call in that session carries it too. Reads, writes and deletes of objects won't appear, since they are Amazon S3 data events. Recording them means turning on data event logging for the bucket, which AWS charges for.